An online furniture shop already describes its order endpoint with a large JSON Schema, built up over years of web development. The team wants Claude's order calls to obey that schema and plans to paste it in unchanged.

Strict tool use on the Claude API is the right feature, and the team can keep working in a familiar format. A strict tool, one defined with `strict: true`, describes its arguments in `input_schema` using standard JSON Schema. The format comes with limitations, however: strict tool use supports only a subset of JSON Schema. The existing order schema can't be assumed to carry over whole. Before placing it in `input_schema`, the team should compare it with the JSON Schema limitations that Anthropic documents and adjust any part outside the supported subset.